**When a standard is followed only some of the time**

Suppose a brand rule, a security standard, or an API design convention is applied unevenly across an organization's work. That inconsistency marks it as a good starting candidate for a skill in Claude Code. Pick a single such item. The policy owner supplies the written source of truth, and an engineer turns it into the skill's `SKILL.md` instructions with Claude's assistance.